Claude Opus, Claude Sonnet and Claude Haiku models do not appear in the support lists for Enterprise Frontier Safeguards (EFS) for customer traffic on Amazon Bedrock (bedrock-runtime) or Claude Models on Google Cloud (Google managed). EFS is a beta Messages API feature in which the company or the customer holds the safety data bucket. Specific versions from those three families, such as Claude Opus 5.6, Claude Sonnet 4.6 and Claude Haiku 5.5, are named for the Claude API and Claude Models on Google Cloud (Anthropic managed). Claude Platform on AWS lists "All models".